**Isn't Claude fast mode one flat price no matter which model I choose?**

No, there are three price levels for fast mode, the `speed: "fast"` option for higher output speed. Per million tokens (MTok), in USD:

| Models | Input | Output |
| --- | --- | --- |
| Claude Opus 5.6, Claude Opus 5.5 | $8 | $40 |
| Claude Opus 5 | $10 | $50 |
| Claude Fable 5.2, Claude Mythos 5.2 | $16 | $80 |

Prompt caching multipliers and the data residency multiplier are applied on top of these figures. On Claude Models on Google Cloud (Google managed), Google Cloud sets the fast mode prices itself. Availability varies too: Claude Opus 5 fast mode is a research preview, and Claude Opus 5.6 has it on Claude Models on Google Cloud (Anthropic managed and Google managed).